**Troubleshooting Claude Tag metric requests: context and scheduled posts**

These entries cover Claude Tag, added to a team channel as @Claude, when it is used to chart metrics from a connected data warehouse.

**A short follow-up posted in the channel wasn't treated as a follow-up.** A new message in the channel, outside the existing thread, begins a fresh conversation. Posting "same chart, but by week" there leaves out what Claude needs. Either reply inside the original thread, or write the new message so that it stands alone, with details such as the metric and the time period.

**You keep retyping background in every reply.** Inside a thread this isn't necessary. Claude reads the entire thread it is asked in, so you can refer to an earlier remark without describing it a second time. Each reply also builds on the previous one, which lets follow-up questions stay short.

**Several unrelated tasks have piled up in one thread.** Claude treats the thread as a single continuing conversation, so every request there is a continuation of what came before. Give each task its own thread.

**You set up a scheduled metrics post without saying how it should look.** A routine is work that Claude runs on a schedule, such as posting key metrics every morning. Name the format when you set one up so that each post stays short, for example one chart and one line of text.

**The routine request gave a time but no time zone.** State the time zone along with the schedule, as in "every morning at 8:00 Eastern Time."